Besides the SPIFFE token itself, a Go program using Workload Identity Federation tells Anthropic which rule, organization, service account and workspace the exchange concerns. The SPIFFE sample takes these from `ANTHROPIC_FEDERATION_RULE_ID`, `ANTHROPIC_ORGANIZATION_ID`, `ANTHROPIC_SERVICE_ACCOUNT_ID` and `ANTHROPIC_WORKSPACE_ID` with `os.Getenv`. They land, in that order, in `FederationRuleID`, `OrganizationID`, `ServiceAccountID` and `WorkspaceID`. The struct carrying all four is `option.FederationOptions`, from the Anthropic Go SDK package `github.com/anthropics/anthropic-sdk-go/v2/option`, and it is passed to `option.WithFederationTokenProvider` alongside the token-fetching function.